**My Claude Agent SDK tool in Python declares `arg_name` in its schema. Do I write `def my_tool(arg_name)` and return a string?**

The shape is different on both ends. A custom tool function in the Claude Agent SDK for Python is async, accepts one dict called `args`, and returns a dict: `async def my_tool(args: dict) -> dict`. Inputs are read from that dict, and the result goes back as a `content` list holding a text block.

```python
from claude_agent_sdk import tool

@tool("tool_name", "When to use this tool...", {"arg_name": str})
async def my_tool(args: dict) -> dict:
    value = args.get("arg_name", "")
    # ... do work ...
    return {"content": [{"type": "text", "text": "result here"}]}
```

The call `args.get("arg_name", "")` fetches the input and falls back to an empty string. Your output belongs in the `text` field.